On the first morning of a speed-up project, the developer of a museum audio-guide script generator on the Claude API has six ideas and wants to race each one against today's setup straight away. She has an eval covering the workload and an approved budget, so a measured latency search fits: many latency changes weighed against each other on that eval.

The search does not open with her ideas. Its first run is the baseline run, where the baseline is the current setup. That setup runs alone, twice, side by side over the same tasks, and none of the six candidates appears in it. Two runs of an unchanged setup will still differ a little, and that gap is what she needs in hand before she can tell whether any candidate made a real difference.